A video-rendering job was still running on Kofi's worker when the user interrupted the agent. Then a result for that job showed up in the session, although Kofi's code had sent nothing.

This is defined behavior in Managed Agents sessions on Amazon Bedrock (beta). The render job is a custom tool, called through an `agent.custom_tool_use` event. The server can close such a call before the client answers it, for example at an interrupt. A result for that event's id, one the client did not send, then appears on the thread that made the call. It can happen whether or not the event carried `evaluated_permission`.

Once that result appears, the call is over. Kofi's worker must not start the tool if it is still waiting, must stop the tool if it is running, and must send nothing more for that id.